Reconciliation is the last of four failure-handling minimums in "Automatic Skill Chaining: REST API + Webhooks", a guide in the Zoom plugin for Claude (anthropics/knowledge-work-plugins). It consists of a periodic REST poll, that is, a recurring query to the Zoom REST API, whose job is to repair missed webhook events. The REST side of the workflow therefore acts as a check on the webhook side. No polling interval is specified in the guide.